**Bare mode, Claude Desktop and cloud sessions: no profiles**

Bare mode (the `--bare` flag), Claude Desktop, and cloud sessions are the three places where Claude Code doesn't read Anthropic profiles or Workload Identity Federation variables. A profile is a named credential configuration file in the Anthropic configuration directory, and the federation variables are `ANTHROPIC_FEDERATION_RULE_ID` and `ANTHROPIC_ORGANIZATION_ID`. Setting those variables, or `ANTHROPIC_PROFILE`, supplies no credential in any of the three. Cloud sessions always use your subscription credentials.